Over 80,000 audience segments can be discovered and explored inside Claude through one marketplace plugin, by Dun & Bradstreet's own count. The figure covers segments across both Dun & Bradstreet and its data partners. The plugin that makes the claim is D&B Digital Audiences, which Dun & Bradstreet offers to marketers and media teams.